The author of a desktop photo-culling tool for wedding photographers registered it as a public client, the type that has no client assertion. She now needs to know which parts of the Claude login run on the photographer's computer.

For Sign in with Claude (beta), a desktop, CLI or mobile app completes the sign-in on the device that started it. In Step 1, the app creates and stores `state`, `nonce` and the code verifier, then opens the authorization URL in a browser. The app also receives the callback, the redirect that carries a one-time code, and checks `state` and `iss` there.

The client type determines where the remaining steps run. As a public client, the photo tool does them in the app: Step 3 exchanges the code for an ID token, Step 4 validates that token, and Step 5 creates or links the account.